**Turning an organization webhook off or back on**

Switching off an Anthropic organization webhook endpoint is an API operation, and so is re-enabling one that the API has disabled, with `disabled_reason` giving the cause. Terraform makes neither change and only reports whether deliveries are being sent, as "enabled" or "disabled". That report is the `state` attribute of `anthropic_beta_organization_webhook`, a data source in the public beta Anthropic Terraform provider.